**Unreadable plugin files and the reach classification**

When a skill's `SKILL.md` or a command file in a plugin version cannot be read, today's rules exclude the `contained` classification. The version is `remote` if it declares an MCP server or a CLI; when it is not `remote`, it ends up `privileged` or without a classification. Versions stored before components were recorded can lack one as well. The Plugins API for Claude Enterprise organizations expresses that absence as `reach: null`, which callers should handle as unclassified rather than equate with `contained`.